To save himself from running a server, a solo developer considers packing everything needed to sign Zoom tokens straight into the desktop app he distributes to his book club members. The Meeting SDK authentication pattern for Electron in the partner-built Zoom plugin, found in Anthropic's knowledge-work-plugins repository, rules this out. One of its guardrails reads: "Do not persist SDK secret or signing logic in Electron bundle." The SDK secret and the code that signs the Meeting SDK JWT, the token that authenticates the app with the SDK, stay out of the packaged Electron app. Instead, the backend generates a short-lived JWT and returns it to an authenticated Electron client session. The app's part is to initialize the SDK, send that token to the auth module, and wait for the auth callback to succeed.